**The key overlap check in `data-consolidate`**

`data-consolidate`, a skill in the Claude for Manufacturing plugin, checks key overlap before it joins a live ERP connector's data with an ERP export. The check applies when both are in hand. Where the overlap turns out to be zero or low, the skill asks the user which of the two is authoritative. That answer goes into the plant's ERP scope, recorded per entity, so the question is asked only once.